Is that plugin or version the one you uploaded? The question comes up after a failed upload to Claude Platform's Plugins API, and the answer starts with your key's ID, which you can find on any earlier upload made with that key. Compare it with the creator recorded on the plugin or version: you need an `api_actor` with a matching `api_key_id`. A key shared by several runs also requires a `release_notes` comparison. The creator is recorded in `created_by`.